Split a Claude API bill into three piles: traffic already batched, standard-tier traffic that someone is waiting on, and standard-tier traffic that can be delayed. Only the third pile offers new savings from batch processing, and at most half of it. With $300 batched, $500 interactive and $200 delay-tolerant, the maximum saving is $100, which is 50% of the $200. That maximum is the batch ceiling used to rank batch processing among cost levers.